Running a creative coding club, a volunteer wants a checklist for judging whether a written concept for a generative artwork says enough for someone to program it. The algorithmic-art skill in Anthropic's anthropics/skills repository gives Claude such a list for its algorithmic philosophy, the written aesthetic movement that is later expressed in p5.js code. To capture the algorithmic essence, the philosophy should express how it manifests through five things:

- computational processes and mathematical relationships
- noise functions and randomness patterns
- particle behaviors and field dynamics
- temporal evolution and system states
- parametric variation and emergent complexity

Separately, the skill states four things the philosophy must emphasize: "Algorithmic expression. Emergent behavior. Computational beauty. Seeded variation." The volunteer can check a draft against the five topics and the four emphases.